An activities coordinator at a retirement home, Tobias, runs a puzzle hour on Tuesdays. Residents always want to check their work afterwards, so before he tries a new way of making puzzles he needs to know whether the solutions come with them and whether they will be sitting beside the clues, spoiling the game.

With Crossword Puzzle Maker, Pagespool's plugin in the Claude marketplace, the printable sheet has three parts: the grid, the clues and the answers. The answers are placed on the last page. Tobias can therefore hand out the grid and clues, keep the final page in his folder, and read from it or pass it round once the residents have finished. He gets the sheet by asking Claude for a crossword about a topic, a list of words or a person.